Every coding assistant he has tried needs step-by-step instructions, and a lead gameplay programmer is tired of writing them. His jobs run for hours and touch a great deal of code. He asks whether any model has been tried on work like this. Epic's testimonial on Anthropic's Claude Platform page addresses it for Claude Sonnet 5.5. Describing its early testing, Epic reported four things. The model managed tens of thousands of lines of code for gameplay system architecture. It "kept responses snappy." It handled multi-hour tasks. It also "delivered with less prescriptive prompting," meaning it needed less detailed direction about how to proceed. These are Epic's observations about Sonnet 5.5, which Anthropic describes as a high-performance model for coding and agents.